For a wedding-venue finder, a developer wants one panel listing every slow lookup. Her filter catches the availability function that she wrote, yet web searches never show up in it.

Claude API OpenTelemetry traces record the two kinds of tool as differently named spans (steps in a trace), in different places. When the API runs the tool, as with a server tool like web search or an MCP connector tool, the tool span sits under that request's API server span. An example is `anthropic.tool_use web_search`. When the Messages tool runner, the Anthropic SDK helper that executes her own tools, runs a custom tool, the SDK emits the span. It has a name like `anthropic.custom_tool_use get_weather` and sits under `anthropic.messages.tool_runner`, between the request that asked for the tool and the request carrying its result. Her panel needs both names, and the custom tool spans require SDK tracing.